**Briefing: the tools and features of the RingCentral Chat plugin**

*What it is.* RingCentral Chat, listed among the plugins in the Claude marketplace, links Claude with RingCentral Team Chat. A user can follow team communications, manage teams and organize the workspace while staying in Claude, with no need to switch tabs.

*Tool list.* The plugin provides nine tools. Five have names that begin with `manage_`:

- `manage_adaptive_card`
- `manage_chat_item`
- `manage_incoming_webhook`
- `manage_post`
- `manage_team`

The other four are:

- `about_ringcentral_mcp_tools`
- `find_person`
- `read_team_chat`
- `send_post`

*Working with teams.* Under the heading "Smart Team Discovery & Management," the listing describes searching for relevant teams, joining or leaving them, and managing team members. It marks these abilities as subject to user permissions, so what a person can do through Claude depends on the permissions that person holds.

*Structured messages.* A second feature, titled "Rich Content & Adaptive Cards," covers how messages are presented. An Adaptive Card is a way to show a message in a rich, interactive and structured form, and the plugin can send such cards to team chats.